An example that passes `query`, `startDate`, `endDate` or `pageSize` to a Zoom MCP tool is an older one, and the Zoom plugin's tool reference in the anthropics/knowledge-work-plugins repository says not to rely on it. For a keyword, a start, an end and a results-per-page count, the names in use are `q`, `from`, `to` and `page_size`. Those four are what the current live schema of the Zoom MCP server specifies.